**Q: My Claude Skills call returned without an error, so I can go straight to downloading, can't I? And what if there's no file?**

Check first. The Claude Cookbook tutorial "Introduction to Claude Skills" (October 14, 2025) confirms that the response holds file IDs before it downloads anything, using `extract_file_ids` from the cookbook's local `file_utils` module. When the list is empty, it debugs by printing the `type` of every block in `response.content`, so you can see what came back:

```python
from file_utils import extract_file_ids

file_ids = extract_file_ids(excel_response)
if not file_ids:
    print("No files found in response")
    for i, content in enumerate(excel_response.content):
        print(f" {i}. {content.type}")
```

The variable `excel_response` is the Python SDK result of `client.beta.messages.create()`, the beta call made with the `xlsx` Excel skill and the code execution tool.